Campaign mode and Entry ID mode are two modes for Zoom Virtual Agent on the web, and both appear in the operational notes of the web reference map. That map belongs to the virtual-agent skill of the partner-built Zoom plugin for Claude in Anthropic's knowledge-work-plugins repository. According to the notes, campaign mode supports central admin routing and lower app-code churn, meaning fewer changes to the application's code. Entry ID mode comes with a caution: it can increase friction, and the map says its use should be selective.